**Taking one install out of a Claude Enterprise MCP tunnel**

An MCP tunnel in Claude Enterprise can run on several clusters or hosts, and each runs its own install of the tunnel stack. Removing one cluster or host takes away only that install. The tunnel and its connectors stay in place. The procedure applies only while another install remains. When the departing install is the last one, you remove the tunnel itself instead.

The removal has seven steps, in this order:

1. Find out which installs share the certificate authority (CA).
2. Move the CA if added hosts stay.
3. Test a remaining install.
4. Stop the departing install.
5. Revoke its tokens.
6. Revoke its CA if nothing else uses it.
7. Delete its credentials.

The first step supplies the record that the sixth depends on. You print and write down the CA fingerprint of every install of the tunnel, including stopped installs and installs that share a cluster or host. Each one is queried with its own name and cluster context on Helm, or from its own deployment directory on Docker Compose.

A few conventions govern the commands throughout, unless a step says otherwise. Helm commands use `values.yaml` and the name `mcp-tunnel`. Docker Compose commands run in the deployment directory of the install in question. An install that was given a different install name uses that name wherever `mcp-tunnel` appears. Teams that deploy with Argo CD or `kubectl apply`, Kustomize included, follow the Helm instructions wherever their tool has no instructions of its own.